**FileChanged hooks and decision control**

FileChanged, the Claude Code hook event for watched files that change on disk, has no decision control. A hook attached to it can't block the file change from occurring. From the hook's JSON output, Claude Code reads two fields: `watchPaths`, which replaces the dynamic list of watched files, and `systemMessage`, which carries a message. The `continue` field is discarded, so returning it from a FileChanged hook has no effect.